**Q: I figured the stricter 5.6 behavior was an Opus thing and Sonnet stayed relaxed. Am I wrong?**

Mostly, yes. Claude Sonnet 5.6 carries the same changes as Claude Opus 5.6, with one exception: Sonnet 5.6 doesn't require data retention, while Opus 5.6 requires 30 days unless Anthropic has authorized zero data retention for your organization.

Three of the shared changes affect response handling on both models:

- Structured outputs and strict tools can stop with `schema_enforcement_failed`, so your code needs a branch for it.
- With `display: "summarized"`, the thinking text arrives only when the thinking block ends.
- The history-editing check, under which editing earlier turns invalidates thinking blocks, is enforced for every account.